The technical director of a theater chain counts 180 lighting commands on one internal MCP (Model Context Protocol) server and 70 sound commands on another. She assumes each server takes a single slot in her agent's configuration, and worries that the built-in shell and file tools take several.

It works the other way round. On a Claude Managed Agents agent (beta), the `tools` array holds at most 256 entries. The built-in toolset, `agent_toolset_20260401`, is one entry. A server wrapped through a self-hosted sandbox worker has no entry of its own; each of its tools declared as a custom tool takes one.

Her total is 180 + 70 + 1 = 251, leaving five entries free. With the built-in toolset included and nothing else in the array, 255 wrapped tools is the ceiling. Declaring only the commands she intends the agent to use lowers the count.